**related-skills-surfacer: output on a strong match**

When the related-skills-surfacer skill in the legal-builder-hub plugin (Anthropic's claude-for-legal repository) finds a community skill that strongly matches the user's task, it outputs one short message. The message gives the skill's name, the registry it comes from and its description, then points to the installer command:

> 💡 The community has a skill for this: **[name]** from [registry] — "[description]". `/legal-builder-hub:skill-installer [name]` to try it.